User-defined tools, Anthropic-schema tools and server-executed tools are the three buckets into which every Claude API tool falls. The primary axis that separates tools is where the code runs. User-defined tools and Anthropic-schema tools are client-executed, meaning the developer's application runs them, while Anthropic runs server-executed tools. A tool's bucket determines what the application is responsible for.